**Q: The Eval-Driven Agent Development repo has both `resources/` and `solutions/`. To jump ahead, do I just have Claude deploy one of the solution agents?**

No, the workshop's CLAUDE.md in anthropics/cwc-workshops rules that out. The `resources/` folder holds the agent and environment definitions, and every change to the agent is made there. The `solutions/` folder holds evolved agent definitions, and Claude is told not to reference them unless explicitly asked.

Even when a participant does ask for a solution, Claude is not to deploy that agent directly. Its instruction is to copy the solution's system prompt changes over to `resources/agent.yaml` and keep iterating on that agent, so the definition in `resources/` remains the one being developed.